**Listed variants in the commerce-agents backend model**

The variant list under a product family is complete by definition in Anthropic's commerce-agents repository: only the variants listed exist. A family is a product with options such as size and color, and each variant is one combination of option values. When a combination has no row, the product is not sold in that combination. The example in `docs/backends.md` is king/blush: with that row absent, the agent tells the customer the product does not come in king/blush and offers the nearest listed variant.